"I created the provider, so the trace headers should be handled," reasoned the developer of a marathon training-plan app. That assumption fails for the Anthropic TypeScript SDK. A propagator is the OpenTelemetry component that writes trace information into request headers, and building a `TracerProvider` from `@opentelemetry/sdk-trace` registers none. The SDK sends `traceparent` and `baggage` using whichever propagator was registered with `propagation.setGlobalPropagator(...)`.

The app adds that registration during startup, combining two W3C propagators in a `CompositePropagator`:

```typescript
import { propagation } from "@opentelemetry/api";
import {
  CompositePropagator,
  W3CBaggagePropagator,
  W3CTraceContextPropagator,
} from "@opentelemetry/core";

propagation.setGlobalPropagator(
  new CompositePropagator({
    propagators: [new W3CTraceContextPropagator(), new W3CBaggagePropagator()],
  }),
);
```

Both instances go in the `propagators` array of the options object, and all three classes are imported from `@opentelemetry/core`.